**Secrets mount once on EKS but rotations never arrive**

A Claude apps gateway deployment on Amazon EKS can mount its secrets on the first deploy and still miss later rotations. This happens when the pods use the Secrets Store CSI driver's AWS provider and the IAM policy allows only `GetSecretValue` on AWS Secrets Manager. Reconciling a rotated secret takes a second action that such a trimmed policy lacks. Keeping both of the secrets policy's actions avoids the problem: alongside `GetSecretValue`, the provider needs `DescribeSecret`.